**Q: I just started using the Claude for Law School Clinics plugin. What is the `client-comms/` folder for?**

It holds the clinic's per-case communication logs. Claude for Law School Clinics is the `legal-clinic` plugin in Anthropic's anthropics/claude-for-legal GitHub repository, built for clinics where supervised law students provide free legal services. Inside `client-comms/`, every case gets its own folder, and each folder contains a running file called `log.md`. That file tracks every contact with the client in both directions, incoming and outgoing. The channels covered are phone, email, text, letter and in-person meetings, so a call from the client and a letter the student mails out both land in the same log for that case.